A decades-old order system still runs a wholesale distributor's business. It has no tests and little documentation, and the CTO's predecessors priced a rewrite and dropped it.

Anthropic's Michael Moore covers this case in "Seven security projects for defenders to start now" (December 2026). For legacy systems that can't be rebuilt, he recommends isolating them, monitoring them closely, and putting a date on their replacement.

He also says migrations that were once too expensive to justify are worth considering again. His reason is that models are increasingly efficient at reading old code, documenting it, writing the tests it lacks, and ensuring a migration or rewrite passes those tests. The CTO can isolate and closely monitor the order system now, set a replacement date, and reopen the old rewrite estimate with those four kinds of model work in mind.